**Updating a Claude memory store: PUT or PATCH?**

Neither one. The Claude Memory Stores beta API updates a memory store with POST, sent to the path that identifies that store. The same path with GET retrieves the store:

```
GET  /v1/memory_stores/{memory_store_id}
POST /v1/memory_stores/{memory_store_id}
```

Here `{memory_store_id}` is the ID of the store in question. The first line is the Retrieve a Memory Store operation and the second is Update a Memory Store. Take care to include the ID when updating, because a POST to the bare `/v1/memory_stores` path is a different operation that creates a memory store.